**The claude-tag-oncall Plugin: Purpose, Channels and Skills**

Anthropic's claude-tag-plugins repository on GitHub includes claude-tag-oncall, a plugin that gives oncall skills to Claude Tag, which is @Claude in Slack. A team sets it up once. From that point, new incident channels begin with the team's context, alert feeds are sorted into signal and noise, alerts and incidents are investigated and fixed where possible, reported customer problems are run to closure, and the rotation handoff runs by itself.

The plugin's work is divided between two kinds of Slack channel. An oncall or monitoring channel is a team's standing channel, the place where its alerts land and where the rotation talks from day to day. A workspace usually has several of these, one per team or rotation. An incident channel is short-lived and is opened per incident, or it is a shared alerts feed. Nothing is set up in an incident channel by hand.

Six named skills make up the plugin:

- `oncall-init` handles oncall setup.
- `incident-init` handles incident setup.
- `incident-investigate` handles investigation, and it also contains alerts monitoring and ticket triage.
- `incident-sitrep` posts status updates.
- `incident-postmortem` writes postmortems.
- `oncall-handoff` runs the rotation handoff.

According to the plugin's README, Claude reaches outside tools through agent connectors. These are connections that a workspace admin sets up once for Claude, under Claude's own identity, so they work in every channel and every session. When a tool has no connection, Claude works from whatever the people present can paste, export, or link.